**Q: Our policy team just sent over one new sentence. With the Claude Cookbook moderation pipeline, must I recompile the whole policy document?**

You can add just that sentence. The Python helper `pipeline.compile_single_rule` in "Content policy enforcement with Claude" compiles one plain-English clause at a time:

```python
addition = compile_single_rule(
    "Sign-up bonus offers greater than $1000 must be flagged for review, "
    "and in New Jersey they are blocked outright.",
    active,
    schema,
    context_schema,
)
```

It compiles the sentence against the schema, reusing existing derived (model-judged) fields from the `active` ruleset where they fit. It then validates with the same repair loop as a full compile, in which validator problems go back to Claude to fix. The additions are appended as a new version of the ruleset instead of being edited in place. The example sentence is synthetic.